Placing a labeled document inside a ZIP file is one way a person can keep its Microsoft Purview label from informing a verdict in Claude Enterprise Inference hooks. The upload then looks, to the label rule, like an image or a text file: a kind that Anthropic reads no labels from. The AI security server has to base its decision on the other fields of the file frame (the message describing the upload) and on file content where the organization sends it. In the beta file checks, this case shows as `not_applicable` in `sensitivity_labels.type`.